# Worked example: matching a team's tools to the product-management plugin

A product team installs Anthropic's product-management plugin:

```
claude plugin marketplace add anthropics/knowledge-work-plugins
claude plugin install product-management@knowledge-work-plugins
```

The team uses Jira for tickets, Slack for conversation, Sketch for mockups and Gong for call transcripts. The plugin's files use `~~category` as a placeholder for whatever tool the user connects in that category, so the task is to find each tool's category and check whether its MCP server (its connector) is included or is only listed as another option.

1. **Jira belongs to `~~project tracker`.** That placeholder might mean Linear, Asana, Jira, or any other tracker with an MCP server. The included servers are Linear, Asana, monday.com, ClickUp and Atlassian (Jira/Confluence), so Jira is covered by the Atlassian entry. A team on Shortcut or Basecamp would find its tracker among the other options.
2. **Slack belongs to `~~chat`.** It is the included server there. Microsoft Teams is the other option.
3. **Sketch belongs to `~~design`.** Figma is the included design server, while Sketch and Adobe XD are the other options.
4. **Gong belongs to `~~meeting transcription`.** The included server is Fireflies. Gong sits with Dovetail and Otter.ai among the other options.

The result is an even split. Jira and Slack are matched by included servers, and Sketch and Gong are listed alternatives. Once the team connects MCP servers for Sketch and Gong, `~~design` stands for Sketch and `~~meeting transcription` stands for Gong.